Guessing a union field from a struct name works for some Anthropic-defined tools in the Anthropic Go SDK and fails for others. The guess succeeds for web search (`WebSearchTool20260318Param` goes in `OfWebSearchTool20260318`) and code execution (`CodeExecutionTool20260120Param` goes in `OfCodeExecutionTool20260120`). Bash reorders its words, so `ToolBash20250124Param` belongs in `OfBashTool20250124`. The text editor drops `Tool`, so `ToolTextEditor20250728Param` belongs in `OfTextEditor20250728`. All four are fields of `ToolUnionParam`.

```go
bash := anthropic.ToolUnionParam{OfBashTool20250124: &anthropic.ToolBash20250124Param{}}
editor := anthropic.ToolUnionParam{OfTextEditor20250728: &anthropic.ToolTextEditor20250728Param{}}
```